**Q: Syntax for calling one tool with several arguments from the MCP Inspector CLI?**

Run the Inspector with `--cli`, set `--method tools/call`, name the tool with `--tool-name`, and add a separate `--tool-arg` for each input. This example asks a Python MCP server for a room for six people at 10 a.m. on March 2, 2027:

```bash
npx @modelcontextprotocol/inspector --cli python path/to/server.py \
  --method tools/call --tool-name find_available_rooms \
  --tool-arg day=2027-03-02 --tool-arg hour=10 --tool-arg people=6
```

The three inputs, `day`, `hour` and `people`, each get their own flag in `name=value` form. The Inspector prints whatever the MCP server sends back, which is the same result Claude would receive for that call.